**Handling a toolUse request from Claude on Amazon Bedrock**

A `toolUse` part in Claude's response on Amazon Bedrock is a request for your application to act; your code, not Claude, executes the tool function. The handling has three steps. First, extract the tool information (`toolUseId`, `name` and `input`) from the `toolUse` part. Second, run your actual tool function with those arguments. Third, send Claude a ToolResult message carrying the outcome, together with the complete conversation history.